When messages fail in a Claude Desktop on third-party (3P) gateway deployment that uses server-side Auto mode checks, where session details are sent so the provider checks risky actions, the remedy has two parts. Disable both relevant settings, then have users restart. One setting is **Allow Auto mode**, and the other is the key `inferenceGatewayAutoModeServerChecks`. Manual shell commands in the Claude tab run unchecked for as long as that key stays off.